**Price, EPS and market cap calls in earnings-preview-single**

`earnings-preview-single`, a skill in the S&P Global plugin (anthropics/financial-services), has Claude collect the same data in Phase 3 for the subject company and every selected competitor. Daily prices cover the last 12 months, diluted earnings per share (EPS) covers eight quarters, and market cap is the latest value:

```
get_prices_from_identifiers
  periodicity="day"
get_financial_line_item_from_identifiers
  diluted_eps, period_type="quarterly", num_periods=8
get_capitalization_from_identifiers
  capitalization="market_cap"
```